Before `/claude-api migrate` edits anything, it needs a clear scope. This subcommand of the `claude-api` Agent Skill updates code for a newer Claude model, and a prompt that names only the target model leaves the scope open. The skill then asks you to choose among the entire working directory, a subdirectory and a list of files. Code for the Messages API and code for Claude Managed Agents (beta) receive an identical question.